**`response.content`: where computer toolset calls appear**

`response.content` holds the blocks of Claude's reply, including any calls to the computer use toolset (`computer_toolset_20260801`) on Claude Platform. A block is such a call when its `type` is `"tool_use"` and its `toolset_name` is `"computer"`. In Python, iterate over the list, test both fields, and hand `block.name` (the member action) and `block.input` (its arguments) to the handler function you wrote, here `handle_computer_action`:

```python
for block in response.content:
    if block.type == "tool_use" and block.toolset_name == "computer":
        content = handle_computer_action(block.name, block.input)
```

Calls to other tools declared in the same request need their own routing.